`list_customer_payments` and `payment_options.payment_gateways` are the two things the Zoho Books connector supplies for processor settlement matching in the month-end-prep skill of Anthropic's Small Business plugin. The first, read for the month, returns payments recorded against invoices, with `payment_mode` and `reference_number`; a processor payout that was recorded as a customer payment appears there. The second is an invoice field naming the gateways (Stripe, PayPal) the invoice was set up to accept, which indicates whose settlement to expect for it.